**Who manages Claude Tag plugins and skills**

Claude Tag plugins and skills, the instructions that show Claude how to use a tool or follow a process in Slack, are configured by an Owner or a Claude Tag admin. Channel members have a narrower role: they can add plugins to their own channel. That ability has one exception, since it is unavailable when an admin has restricted editing.